Priya inherited a small automation agent from a colleague who left the team. It runs on a different model than she expected, and she wants a list of the places to check before she changes anything.

A Claude Agent SDK session gets its configuration from three places. The first is settings files, such as `.claude/settings.json`, which hold permission rules, hooks and other Claude Code configuration. The second is environment variables. The third is the `options` object handed over when the session starts, typed as `Options` in TypeScript and `ClaudeAgentOptions` in Python.

The model is a good example of why all three matter: the `model` option, the settings or the environment can each select it. Priya should read the `query()` call, then the settings files, then the environment the program runs in.